Logs from a gardening advice app show something its developer first takes for a bug. A user asked, "Why do tomatoes split after rain?", and `claude-opus-5-6` replied without retrieving any page, even though the web fetch tool was listed in the Messages API request.

This is the expected behavior. Web fetch retrieves full content from specific webpages and PDFs, and Claude doesn't call it for general-knowledge or open-ended questions that reference no particular page. Such questions are answered directly, in the same way as "What are best practices for REST API design?"

If the developer wants an answer grounded in one growing guide, the request has to point at it. Putting the URL in the user message does that: "Using https://example.com/tomato-guide, explain why tomatoes split after rain." Naming a specific page without a URL also works when the web search tool is enabled to locate it.